Claude models numbered 4.6 or lower on Amazon Bedrock (`bedrock-runtime`) can return a 400 error when they receive API version `2026-10-21`, which the latest Anthropic SDK sends by default. Avoiding that takes two steps. First, keep the SDK release already in use, or install the final major version that predates `2026-10-21`. Second, record that choice at the place of installation so a future install leaves it alone, which is pinning the version.